Listing memory stores in Claude Managed Agents for Amazon Bedrock (beta) does not show a store's `description`, `metadata` or `backend`. A client that needs those fields has to retrieve the store individually, using its `id`:

```
GET /anthropic/v1/memory_stores/{memory_store_id}
```

The extra request is needed because each entry returned by `GET /anthropic/v1/memory_stores` holds only some of a `memory_store`'s fields. That reduced entry is the object named `BetaManagedAgentsBedrockMemoryStoreListItem`.